Tomasz, a data engineer, has been copying token counts into a spreadsheet to work out how often his Claude Code session reuses earlier work. The `/usage` command already gives him that summary for the prompt cache.

Once the main conversation has received its first response, Claude Code adds a `Prompt cache (main)` line to the Session block of `/usage`. The line shows the session's hit ratio, its miss count, and whether the cache is warm right now. If Tomasz prefers to keep those figures on screen, a status line script can read the same numbers from the `prompt_cache` object.

Both the `/usage` line and the `prompt_cache` object require Claude Code v2.1.251 or later.